**Working on a Google Maps listing from Claude**

Reviews and replies, posts, photos and videos, hours, categories and services are all parts of a Google Business Profile, which is the Google Maps listing. Together with locations, details, verification and performance insights, these are items that the OG Ads Manager plugin says it covers from Claude with Opus Growth. The component that holds them is named `business-profile` in the Claude marketplace listing.